Reading multiple files and fanning out across items are cases where a coding agent can be told to start several subagents (helper agents) in the same turn. Work that one response can complete directly is the opposite case, where it can be told to start none. One short prompt states both rules:

```text
Do not spawn a subagent for work you can complete directly in a single response (e.g. refactoring a function you can already see).

Spawn multiple subagents in the same turn when fanning out across items or reading multiple files.
```

This toy example of subagent guidance is written for Claude Opus 4.8, which tends to spawn fewer subagents by default.